The **Customer use** answer and its counterpart, internal use, can come up at two points when a company seeks Enterprise Frontier Safeguards (EFS, in beta) through a vendor. The first is in the application: when a cloud account is linked, Anthropic's Verification Portal can ask which use it's for, and changing the answer afterward can take a support request. The second is EFS setup, where the company answers how each organization is used. Selecting **Customer use** there is a choice the company can't undo itself.